**Claude typed up my family's rice recipe nicely, but I follow the steps without knowing why they work. Can it teach me?**

It can. After digitizing a recipe, Claude can explain the reasoning and science behind the cooking steps as a follow-up in the same conversation, so you understand what is actually happening in the pan.

Ask for a more detailed walkthrough of the entire recipe, then point at the specific steps that puzzle you. For a dish with a sofrito base, you might ask Claude to explain the technique and why the order of adding the vegetables matters. For the rice, you could ask, "What's happening chemically when I brown the rice first?"